Lifestyle-emotional was the subtask type behind Approach 2 in the sample run of the Claude Cookbook orchestrator-workers tutorial (Python, published December 19, 2024). In that pattern an orchestrator LLM defines subtasks and worker LLMs carry them out. This worker wrote no spec sheet for the eco-friendly water bottle. It returned story-driven prose addressed to the reader as "you", built around values, personal identity and belonging to a movement, and it closed with the line "Welcome to the movement. Welcome home."